**Q: I assumed `Ctrl+C` would drop me out of an attached background session, but it killed Claude's answer halfway. What gives?**

A single `Ctrl+C` is still an interrupt. While you're attached to a Claude Code background session it behaves as usual: it cancels the response in progress, or a running `!` shell command, and you stay attached.

`Ctrl+C` only detaches when you press it twice on an empty prompt. If you want to step away without cancelling anything, `←` on an empty prompt or `Ctrl+Z` are the detach keys to use. Agent view, the `claude agents` screen these sessions live in, is a research preview, and its keyboard shortcuts may change.